The `display` field in the Python Agent SDK's `ThinkingConfig` chooses between `"summarized"` and `"omitted"` thinking text, but Claude Code does not always forward it. On providers such as Amazon Bedrock and Google Cloud's Agent Platform, Claude Code doesn't pass `display` for earlier models that it recognizes. Those are Opus 4.6, Sonnet 4.6, Haiku 4.5 and earlier models, and each of them uses its default.